Imagine a Claude Managed Agents session with a session budget of "500", which means $5 because the amount is in cents. Partway through its work, the session's list cost hits that cap, or passes it by a fraction, and the platform pauses it. Raising the budget is what lets the session carry on. The way to recognize this kind of pause is the value the session reports: `stop_reason: budget_reached`.